Anyone using Claude on Google Cloud's Vertex AI who wants to define MCP tools, resources and prompts, access resources, use prompts from a client, or implement a client can study these in Claude Academy's "Claude on Google Cloud" course. Lessons on MCP clients and on the server inspector are included as well. MCP abbreviates the name of the module that holds them, "Model Context Protocol", which comes right after "Features of Claude".